A developer looking for the standards behind Zoom's authorization flows has three documents to read. The Device Authorization Grant is defined in RFC 8628, Proof Key for Code Exchange (PKCE) is defined in RFC 7636, and the OAuth 2.0 Authorization Framework is RFC 6749. The Zoom plugin for Claude, in Anthropic's knowledge-work-plugins repository, names these three in its OAuth flows guide as the RFCs that Zoom OAuth follows.